**Telling a command result from a file result**

*I'm rendering Claude's code execution activity in a UI. How do I know whether a result came from running a command or from touching a file?*

Look at the type name. With current tool versions (`code_execution_20250825` or later), a Bash command returns `bash_code_execution_result`, and file operations return types matching the pattern `text_editor_code_execution_*_result`. A Bash result looks like this, wrapped in a `bash_code_execution_tool_result` block:

```json
{"type": "bash_code_execution_tool_result", "tool_use_id": "srvtoolu_xyz789", "content": {"type": "bash_code_execution_result", "stdout": "   A  B  C\n0  1  2  3\n1  4  5  6", "stderr": "", "return_code": 0, "content": []}}
```

The legacy Python-only tool, `code_execution_20250522`, used `code_execution_result`, which the current versions do not send.